**Will my Claude Code mod's UI work outside the terminal?**

Half my team uses the Desktop app and a few people live in VS Code. I figured mod drawing was terminal-only.

**Answer:** It isn't. A render site is a place where a mod's `ui.render` hook can draw, and these sites work in the terminal, the Claude Code Desktop app, and the VS Code extension:

- `Pane`
- `AbovePrompt`
- `AskUserQuestion`
- `Spinner`
- `UserMessage` and `AssistantMessage`
- the tool call sites

For any other site, check where it's raised before relying on it in all three apps. Inside the hook, `e.surface` tells you which app is drawing.